An `anthropic_access` activity, the Access Transparency record on the Compliance API Activity Feed, carries a unique `id` and several fields showing where the content belongs. `organization_id` gives the organization in tagged format (`org_...`), and `organization_uuid` gives it as a UUID. `workspace_id` is a string or null. `user_profile_id`, tagged `uprof_...`, is present only when the accessed or preserved content was created under a user profile.